Accountability and confidence in an AI program grow from a regular measurement routine, according to Anthropic. Problems surface early when pilot success metrics are tracked every week, trends become visible in a monthly review, and changes should follow the data instead of assumptions. This weekly and monthly rhythm is recommended in Step 2, "Launch a pilot," of Anthropic's Enterprise AI Transformation Guide for Life Sciences.